An early request may be needed on the AWS side: where resource control policies (RCPs) bar outside accounts from an AWS organization, Anthropic's AWS account requires an exception. The region is another decision, and `us-east-1` is the one that Anthropic suggests from the supported list. Both items concern the Amazon S3 bucket that a Claude Platform customer uses with Enterprise Frontier Safeguards (EFS), which is in beta.